**Q: I'm a regular Claude user with a general question, and I came across an Anthropic email address for "authorities and regulators." It looks like a direct way in. Can I just write to it?**

That address isn't meant for your question. Anthropic reserves its designated email contact for government authorities and regulators seeking a point of contact, for official requests for information or documentation, and for governmental submissions to remove content. Inquiries that don't come from a government authority or regulator should not be sent there, and Anthropic directs other types of inquiries to separate mechanisms. If your question happens to be about getting content taken down, user requests for content removal go through Anthropic's Illegal Content Reporting mechanisms.